Four platforms share a single beta header for adding or removing Claude Fable 5.2 tools in a `role: "system"` message without editing `tools`. They are Microsoft Foundry, Claude Models on Google Cloud (Anthropic managed), Claude Platform on AWS, and the Claude API, and the header is `inline-tools-2026-09-15`. If a change merely names a tool by reference, a different header also does the job where the platform supports it: `mid-conversation-tool-changes-2026-07-01`.